Invite links, the shareable links for joining a Claude organization, have different availability depending on plan and sign-in setup. New Team organizations have them enabled by default. Enterprise plans without single sign-on (SSO) have them disabled by default, and admins can enable them in Organization settings > Organization and access. SSO organizations cannot use invite links at all, because their member provisioning is managed through their Identity Provider.